# How to regenerate the tlsTerminate test fixture CA in sandbox-runtime

The anthropics/sandbox-runtime GitHub repository, home of the Anthropic Sandbox Runtime (`srt`), keeps two files named `ca.crt` and `ca.key` in `test/fixtures/tls-terminate/`. Together they form the tlsTerminate test fixture CA, a self-signed certificate authority (CA) meant for tests only and used by `test/sandbox/mitm-ca.test.ts`.

**When to regenerate.** The fixture's README names two occasions: the files have been lost, or they need rotating. In either case it says to use the same command that first produced them.

**The command.**

```sh
openssl req -x509 -newkey rsa:2048 -nodes -sha256 \
  -keyout ca.key -out ca.crt -days 36500 \
  -subj '/CN=srt-test-ca DO NOT TRUST/O=sandbox-runtime test fixture' \
  -addext 'basicConstraints=critical,CA:TRUE' \
  -addext 'keyUsage=critical,keyCertSign,cRLSign' \
  -addext 'subjectKeyIdentifier=hash'
```

It writes the private key to `ca.key` and the certificate to `ca.crt`, and the `-subj` value puts the words "DO NOT TRUST" into the certificate's subject.

**Keep the extension lines.** The three `-addext` options have a job in the test suite. They make the result a v3 certificate carrying basicConstraints and a subject key identifier (SKI). That is what lets the `openssl verify -x509_strict` test in `mitm-leaf.test.ts` accept the fixture CA as an issuer.

**Handle the key as a fixture.** The private key is committed to the repository on purpose. It is never used outside the test suite, and the README warns that it must never be trusted by anything.